**Q: Medgate used Claude Code purely for writing code, didn't it?**

No. Medgate's three-month pilot extended beyond coding to project management. According to Anthropic's case study on the telemedicine provider, Claude Code analyzed Azure DevOps issues and Jira tickets. It automatically generated implementation plans and broke complex healthcare features down into manageable tasks. Non-developers took part as well: business analysts used Claude to create technical specifications from stakeholder requirements. Medgate ran the pilot with the consulting firm OWT, whose development framework integrates AI at every stage from requirements definition through testing and deployment.